`anthropic-helper` cannot be used to label an Agent Skill, because `anthropic` is a reserved word, as is `claude`. `Process_PDFs` fails for a different reason: capitals and underscores fall outside the permitted set of lowercase letters, numbers and hyphens. A label longer than 64 characters, or one with XML tags in it, is also out. An acceptable choice is:

```yaml
name: process-pdfs
```

All of these limits apply to the required `name` field in the `SKILL.md` YAML frontmatter.